The `advisor` tool is how Claude Managed Agents (beta header `managed-agents-2026-04-01`) presents an advisor roster entry, `{"type": "advisor", "model": ...}`, to the working model at runtime. It is available on the primary thread and lets the working model consult a more capable model mid-turn. The tool takes no input. The working model writes no query, because the advisor reads the whole conversation up to the call.